A school district's substitute teachers no longer need their own rule for a lesson-planning add-on in Claude. The developer writing the Python cleanup knows the group ID and the plugin ID but is unsure which one goes first.

In the Python SDK, the Plugins API method is `client.organization.plugins.installation_settings.remove`. It deletes one target's installation setting, the rule for who can use an organization-owned plugin. The target is the first, positional argument, and the plugin is passed by keyword as `plugin_id`:

```python
client = anthropic.Anthropic()

removed_setting = client.organization.plugins.installation_settings.remove(
    "rbac_group_01F3xQqQzXyWvUtSrQpOnMlK",
    plugin_id="plugin_01Hq3vX8kZcN2mB7pR4tY9wL",
)

print(f"Cleared a rule on {removed_setting.plugin_id}")
```

The returned object exposes `plugin_id`, as the last line shows. The call works for Claude Enterprise organizations, with an Enterprise Admin API key that has the `write:plugins` scope. A target holding no setting of its own returns `404`.